A solo founder building a blog platform on Laravel has just added a framework helper to Claude and is unsure what to type. She expects there might be special syntax to learn.

With Laravel Boost, the MCP server plugin for Laravel in the Claude marketplace, she simply asks Claude to help with Laravel-specific tasks. The listing gives four example prompts:

- "generate a migration for a posts table with title and content columns"
- "create an Eloquent model with relationships"
- "set up API routes for a resource controller"
- "run artisan commands to clear cache and optimize the application"

All four are ordinary sentences. For her blog platform, the first prompt is a fitting start, since it asks for a posts table with title and content columns, and the second covers the model and its relationships.